Anything, the startup whose agent builds apps for non-technical users, had Claude integrated in a day by building with the Claude Agent SDK, a collection of tools for creating agents on top of Claude Code. Anthropic's case study also reports that Claude Opus 4.6 performed strongly enough from the start that Anything's team did not need the weeks of testing and iteration it would typically budget for a new model.